When a Power BI measure written in DAX needs to be drafted, or an existing one needs debugging, the Power BI Skills - Automations.app plugin in the Claude marketplace lists a skill for the job. The same skill is described as covering filter context, ratios, and the way subtotals behave. Its name in the plugin's listing is `power-bi-dax-measures`.